**Sending a text through Zoom Phone must take a write scope. Which one?**

The listed scope is a read scope. According to the granular OAuth scopes reference in the Zoom plugin for Claude (anthropics/knowledge-work-plugins), the Zoom Phone endpoint "Post SMS message" uses `phone:read:sms_message` or `phone:read:sms_message:admin`. The reference gives no `:master` variant for posting. "Get SMS by message ID" uses the same scope name, `phone:read:sms_message`, in unsuffixed and `:admin` forms, and it additionally lists `phone:read:sms_message:master`. Posting a message and fetching one by ID therefore share a scope name in the plugin's reference, and the only difference between the two entries is the `:master` form, which appears for the fetch endpoint alone.